A two-person team behind a wine cellar inventory app wants the simplest possible link between its help desk and the code that has Claude sort tickets. Nobody on the team wants to take on a complicated build.

Pull-based integration is the easier of the two ways to connect Claude ticket routing to a support ticket system. The team's code retrieves the latest tickets on a given schedule and routes them at the moment it pulls them. The script still has to be wrapped in a service, and the help desk's APIs determine whether this approach is the right fit.

The schedule deserves care. If the pull frequency is too high, the code might make unnecessary calls to the support ticket system. If it is too low, routing might be overly slow, with a collector's question about a failed import waiting for the next pull.